LinkedIn Ads Optimizer – Automations.app is a plugin listed in the Claude marketplace and made by Automations.app. Its job is to audit LinkedIn Ads in Campaign Manager. According to its listing, the audit reaches across B2B (business-to-business) pipeline, Lead Gen Forms, targeting, creative, objectives, the Insight Tag, the Conversions API, attribution, budgets and experiments.